Two developers, Amara and Felix, were chasing an odd response from Claude Code. Amara kept pasting pieces of the chat to Felix, but he could not get the same result, because the pasted messages did not show what instructions, tools and settings had gone out with the request.

Claude Code's local session transcripts, the records of a session kept on your machine, now carry that information. Version 2.1.300, released October 14, 2026, changed them to also record each API request's system prompt, tools and parameters. As a result, a transcript you choose to share can reproduce a request exactly.

If Amara reproduces the problem on 2.1.300 or later and decides to hand Felix the transcript, he has the system prompt, tool list and parameters behind the request rather than just the visible conversation.